Claude Managed Agents became available in beta on Amazon Bedrock on December 1, 2026. AWS operates it there and bills the usage, and AWS IAM controls access. Two days later, on December 3, 2026, the Terraform provider for Claude Platform launched in beta and could manage agents, memory stores, and memories on Claude Managed Agents on Amazon Bedrock. On Claude Platform on AWS and Claude Models on Google Cloud (Anthropic managed), the provider could manage many of the resources that it supports.